**Checking that model output is valid JSON**

To score whether a model produced parseable JSON, a Python code grader can simply try to load the output and watch for a decoding error. Text that `json.loads` accepts after `text.strip()` earns a perfect 10, while text that triggers `json.JSONDecodeError` earns 0. In the Claude Academy course "Claude with Google Cloud's Vertex AI", this check is the helper `validate_json`:

```python
import json

def validate_json(text):
    try:
        json.loads(text.strip())
        return 10
    except json.JSONDecodeError:
        return 0
```